Picture an agent in Claude Managed Agents running a bash command. The decision to run it is made in the agent loop, on Anthropic's orchestration layer. The loop issues a tool call, and the command then executes somewhere else: an isolated compute instance that also handles file operations and code. A common misreading is that the loop runs inside that instance too, but it does not, and it acts on the instance only through tool calls. The isolated instance is called the Container.